**I set a token on my message thread, then an automatic resume died. Is the token still good to go for the retry, or do I touch it?**

You need to handle it, and how depends on what you do next. This applies to Anthropic Go SDK message threads (beta) when you try again after an automatic resume fails or after you leave its stream. If you set a token on the thread, set it again to repeat a `Send` that had messages. If you replace the history instead, clear the token.

The retry starts the call over, so output is billed again and tools can run again. Pass the call's other params and request options again as well, since the thread keeps only the container and, if that call created the thread, its `System` and `Tools`.